**Since moving from an API key to App Attest, my `ClaudeError.missingCredential` handler misses auth failures. What changed?**

The error case did. Claude for Foundation Models, the beta Swift package for Apple's OS 27 betas, reports authentication failures through its own `ClaudeError` type: `.missingCredential` in general, and `.attestationFailed` when you use App Attest. Give each a clause:

```swift
do {
  let response = try await session.respond(to: prompt)
  print(response.content)
} catch ClaudeError.missingCredential {
  // General authentication failure.
} catch ClaudeError.attestationFailed {
  // App Attest authentication failure.
} catch {
  print(error.localizedDescription)
}
```

Keep the final general `catch`. Invalid requests, permission errors and other unmapped API errors have a type that the package doesn't make public, so only that clause handles them, with the API's message in `localizedDescription`. Transport errors land there too.